**Q: The analytics dashboard shows placeholders where our custom skill names should be. If I pull the data from the API instead, do I get the real names? (Claude Enterprise, CMEK enabled.)**

You won't. With a customer-managed encryption key (CMEK) on Claude Enterprise, the changes to admin analytics for skills and connectors apply both in the claude.ai analytics dashboard and through the Claude Enterprise Analytics API.

In both places, the names of custom skills and custom plugins are replaced with a placeholder, and the names of custom connectors are hidden. The usage figures change as well: they leave out usage in chat, including chat in the unified Claude experience, which brings chat and Cowork together. Skill and connector numbers in these reports therefore don't reflect what members did in chat.